**Q: What background does Claude need so our volunteer materials fit our organization and brand?**

Claude Academy's volunteer management use case lists this as required context, and you should provide whatever is relevant:

- Organization name, mission and program overview
- Specific volunteer roles and responsibilities
- Current volunteer numbers and the student or client populations served
- Training requirements and background check policies
- Existing branding, logos or style guides, if available
- Communication preferences and organizational culture
- Current background check providers

Existing materials count as context too. The example gives Claude PDFs: an organizational overview, and a volunteer program handbook with role descriptions. Supplying your program structure and current documents is how the infrastructure Claude creates comes to match your specific needs and brand.